The lead agent for a map-tile caching server is allowed to clone itself, but its developer left the lead's description blank, thinking that field was only a label for humans.

In Claude Managed Agents (beta), a coordinator picks whom to spawn by reading each roster entry's name and description. The `{"type": "self"}` entry in `predefined_agents` appears under the lead's own name, so the lead's `description` is the place to say what a copy is for. Each specialist's `description` should state what it does, what to give it and what it reports. Two examples for `client.beta.agents.create` in the Python SDK:

```python
# lead
description="Plans and makes code changes and integrates specialist reports. A copy can be spawned to own one independent change."
# test writer
description="Writes and runs tests. Give it the module path, the behavior to pin down, and the test command; it adds test files, runs them, and reports results with output."
```

Roster names must be unique, and no agent should be named `self`.